**Side effects of `auto` in Bedrock agents**

`auto` is a permission policy under which a tool call can run without approval, wait for it, or be denied. In Claude Managed Agents on Amazon Bedrock (beta), it brings two side effects. First, the service can make extra model requests to evaluate a tool call, and the Charges section of AWS's guide to Claude Managed Agents explains how AWS bills them. Second, an MCP toolset's policy extends to tools that its AgentCore Gateway (the MCP server on Bedrock) adds later, so under `auto` those later tools can run unapproved.